# How to drive desk_agent from your own agent loop

`desk_agent`, the auto-claims eval behind the latency cookbook in anthropics/claude-cookbooks, leaves the agent loop to you. These steps wire it up.

1. Load the tasks with `load_items("final")`, which returns dicts. Your loop may read `id`, `type`, `level`, `cluster`, `claim_id` and `user_turn`, but only `user_turn` goes to the model. Leave `key` and any field starting with `_` to the tools and graders. Resample results by `cluster`, which pre-screens at one repair shop share; every other task is its own cluster.
2. Build the prompt and tools. `system_prompt()` appends `NO_COMMENTARY` if you pass `no_commentary=True`. `tool_specs()` returns five lookups and three recorders, ready to pass as `tools`. A recorder is the tool that submits an answer; `RECORDERS` maps each task type to its recorder.
3. Get the first user message from `first_turn`. With `prefetch`, it also carries the claim record and, for a quote, page 1 of the estimate.

```python
big_pages = True
items = load_items("final")
item = items[0]
system = system_prompt(no_commentary=False)
tools = tool_specs(big_pages=big_pages)
first = first_turn(item, prefetch=True, big_pages=big_pages)
```

4. Answer tool calls with `call_tool(item, name, args, big_pages=big_pages)`, which returns a string that starts `"ERROR: "` on bad input. The `big_pages` option doubles page sizes and alters three tool descriptions, so all three functions need the same value.
5. Stop when `is_terminal(name)` is true, meaning a recorder was called. The first recorder call in that turn is the answer.
6. Enforce the limits. An attempt gets `TURN_CAP` (16) model calls, and `TURN_CAP_MESSAGE` is added to every tool result of the last turn before the cap. Send `NUDGE_MESSAGE` once after a turn with text and no tool call; a second such turn ends the attempt unanswered.